As of 2026-04-28, the WG Leads championed two pieces of Model Context Protocol (MCP) SDK work: a tier review recurring every quarter, and cross-SDK guidance on adopting stateless transport, which was in progress with a 2026 Q2 target. Per-SDK maintainers championed a third, bringing 2026-06-30 spec support to the Tier-1 SDKs, which stood at the planning stage with a 2026 Q3 target. These three items made up the active work list in the MCP SDK Working Group's initial charter.